Bookmark https://platform.claude.com/docs/en/about-claude/models/model-ids-and-versions for "Model IDs and versioning", the Claude Platform page that describes how Claude model IDs work and how aliases and pinned snapshots work. A model ID is the string that names a model on a platform. Claude Fable 5.1, for instance, is `claude-fable-5-1` on Microsoft Foundry and `anthropic.claude-fable-5-1` on Amazon Bedrock.